**A receiver on a custom port with no events chosen yet**

Picture a server that listens on port 8443, is reachable only by its numeric address, and belongs to a team that hasn't decided what to subscribe to. It can't yet be registered for Claude API organization webhooks (beta). Anthropic delivers only over HTTPS to port 443, and the host has to be a public domain name, not an IP address. The team also has to pick one event type or more, such as `external_storage.failed`, before creating the endpoint. The address goes in `url` and the event types in `enabled_events`.